A DevOps engineer reviewing her team's Claude Code setup finds automation entries that send requests to assorted web addresses, some of them left over from old experiments. She wants to narrow where those requests can go, and her manager asks whether only company-supplied automation could run at all.

These entries are hooks, and Claude Code has a setting for each goal. `allowedHttpHookUrls` limits which URLs HTTP hooks can target. It can go in any settings file: `~/.claude/settings.json`, `.claude/settings.json`, `.claude/settings.local.json`, or the managed settings the organization deploys.

Her manager's stricter request calls for `allowManagedHooksOnly`, which runs only the hooks the organization deploys. That key is managed-only, so it has to be part of the organization's deployed settings and cannot go in a user, project or local file.